**Q: I'm new to writing tools for agents. My understanding is that, in Anthropic's single-agent-loop-kit, the text telling the agent about a tool is meant to be really short. Have I got that right?**

Yes. The kit's tool spec template, `skill/templates/tool_spec.md`, limits it to one or two sentences. The field is written like this:

```markdown
**Description the agent sees** (what it does and when to use it, one or two sentences).
```

Those sentences need to cover two things: what the tool does, and when the agent should use it. Other details have their own places in the spec, including a table for inputs, a list of the APIs the tool wraps, and a table of preconditions. The template also says to keep real ids out of the description and to describe their format instead.